**Q: My guess is that already being on AWS made Claude easier for Cox Automotive to roll out. Right?**

Correct. Cox Automotive is a long-time AWS customer, and it found that accessing Claude models through Amazon Bedrock significantly streamlined its generative AI deployment. Chief Data Officer Ben Flusberg put it this way in Anthropic's case study: "Integrating Claude through our established technology infrastructure made everything easier." Ease of deployment was one factor among several. Claude had also stood out on latency, cost and accuracy when Cox Automotive tested major large language model providers directly through their APIs.